`"additionalProperties": false` is mandatory on objects in Claude structured outputs schemas, so Claude returns only the keys the schema names. Each key belongs in `properties`, or is a field of the class or schema passed to the SDK. With this schema, Claude can return `city` and `country` and nothing else:

```json
{
  "type": "object",
  "properties": {
    "city": { "type": "string" },
    "country": { "type": "string" }
  },
  "required": ["city", "country"],
  "additionalProperties": false
}
```

If `properties` is empty or left out, the API accepts the object, but `{}` is all Claude can return for it.